The choice between two Claude features turns on what should load and when. If fixed background knowledge should be present every time a chat begins in one particular space, the fit is a project. If a specialized procedure should switch on dynamically when a task needs it, and should work everywhere across Claude, the fit is a skill, a packaged folder of instructions, scripts, and resources.